**I work under two organizations. After switching to the second, I continued an earlier conversation in Claude Code and hit a 403. Related?**

Quite possibly. In Claude Code, continuing a conversation that comes from another organization can cause a 403, and the same holds for the Claude Agent SDK. When the failure shows up on a continued conversation, find out which organization that conversation came from and compare it with the one you're using now.

If they match, treat it as an ordinary 403 `permission_error` from the Claude API, meaning your API key doesn't have permission to use the specified resource. In that case, check your organization's access and workspace settings in the Claude Console at https://platform.claude.com.